A payments engineer runs a fraud check through a Claude API agent, and it must clear before payment authorization times out. Most checks finish quickly, but now and then one keeps looking things up far past the deadline.

His problem is the worst case, so the levers are limits on the longest task, enforced by his code or the API. He can cap the agent loop with a timeout and a turn cap, which bound elapsed time and the number of turns. He can cap each individual call with `max_tokens`. He can also give the model a task budget or tell it the elapsed time.

To see whether the limits work, he should track a tail measure such as p90 time to last token in his eval, and confirm that accuracy still clears his quality bar.